The linked billing terms allow Anthropic to share information about a customer with the product that the customer links to. That information may include the customer's name, email, organization name, and similar details. Linked billing is the beta feature, announced November 17, 2026, through which a product built on the Claude API bills a customer's usage to that customer's Claude Platform organization.